Opening the same Claude Code conversation in two terminals doesn't move Remote Control, the link to claude.ai/code and the Claude app, into the newer one. While the first terminal has it on, it stays there until you ask for the move by typing `/remote-control` in the second terminal. Claude Code signals this situation when you resume the conversation in that second terminal, by displaying the notice `Remote Control not started here`.